**How do two Claude Code sessions on one computer actually reach each other?**

*New to this. When one session messages another on my laptop, what does the message land in?*

It lands in an inbox socket. Claude Code binds one for every session that has cross-session messaging enabled, and other sessions on the same machine deliver their messages to it. A session started in bare mode is the exception, since it gets no socket and can't receive messages.

The kind of socket depends on the platform. On macOS and Linux it's a Unix domain socket, and that includes Linux running inside WSL 2. On native Windows it's a named pipe. Messages between sessions on the same machine travel over this channel and never pass through Anthropic servers.